A wedding photographer has a particular way of writing the email that goes out with a finished gallery: a set order of topics, a certain tone, a reminder about downloads. She needs it perhaps twice a month and wants Claude to know the routine without dragging it into unrelated conversations about lenses or travel.

A skill fits this need. In Claude, a skill is a folder holding a set of written instructions that Claude can follow. What makes it suitable is the timing: Claude reads the full instructions only when a job calls for them. She writes her gallery-email routine down as a skill, and Claude opens those instructions when she asks for a delivery email. When she asks about something else, the full text stays unread.